**`prefix_mismatch_behavior` and broken compaction conditions**

`prefix_mismatch_behavior` governs the outcome when a thinking block fails the prefix check, the comparison that preserved-thinking models like `claude-opus-5-6` make between old thinking and the conversation behind it. With Claude API compaction (beta, `compact-2026-09-04`), such a failure can show up on the compaction request itself, because the thinking it carries is checked; an edited message or a changed `system` or `tools` can trigger it. It can also show up on the first later request that sends kept thinking whose conditions weren't met. The compaction block is still accepted on later requests. The setting needs the `thinking-binding-controls-2026-08-01` beta header.